`ai-readiness`, the portfolio AI scan in the private-equity plugin of Anthropic's anthropics/financial-services repository, opens by telling Claude to ask the user where the portfolio materials live, with the instruction "Don't assume". Claude is to offer three options. The first is MCP servers: a data room, SharePoint, Google Drive, or a portfolio-ops database if one is connected. The second is local files, given as a folder path on disk. The third is file uploads of PDFs, PowerPoint or Excel, dragged directly into the conversation.